Different types of work get separate workspaces, but the Claude models running inside all of them are the same. Anthropic's Austin Lau made this point on June 3, 2026, and it holds for every place Claude appears, including chat, Claude Design, Claude Code and Claude Cowork. Two of those workspaces also have one engine in common under the hood: Claude Code and Claude Cowork.